**Recents and "View all" in the Claude app**

Recents is the list of conversations in the Claude app where bulk deletion takes place. To open it, hover over the left side of the window and select "View all". From Recents, a user can check several conversations and remove them together with the "Delete Selected" button, without opening each conversation in turn.